**`retry-after` is absent on spend-cap 429s**

The `retry-after` header tells a client how long to wait, but the Claude API leaves it off one kind of 429 `rate_limit_error`: the one issued when an organization reaches its usage tier's monthly spend cap. Requests continue to fail until access resumes. To separate this case from a rate limit programmatically, inspect the error code rather than relying on the 429 status alone.